**Q: Code review: a PR bumps our Claude Fable 5.2 coding agent from default effort to `xhigh` "to be safe." Approve?**

Ask for numbers first. The API default for Claude Fable 5.2 is `high`, and that's the recommended starting point, since most of the gain in capability is already present at that level. `xhigh` is meant for your hardest long-running coding and agentic work, and specifically where you've measured a gain. If the author's evals show an improvement on such tasks, approve it for those tasks.

Be stricter still with a PR proposing `max`. That level is reserved for measuring the model's ceiling and for the rare task where time and tokens don't matter.